Yesterday the database behind an online shop went down, and the on-call engineer who brought it back has been asked to explain in writing what happened and why. He has had little sleep and has not started the report.

Incident response is among the workflows that the Engineering plugin for Claude covers, according to its listing in the Claude plugin marketplace. The example prompt given there fits his morning closely:

```
Write a post-mortem for yesterday's database outage with root cause analysis
```

A post-mortem is a written review produced after an incident, and root cause analysis is the part that traces a failure to its underlying cause. The prompt names the type of document, the incident it concerns and the analysis it should contain. The listing, at claude.com/marketplace/plugins/engineering, also says that the plugin works with existing tools or standalone.